**Field notes from a week with a community-events assistant**

The assistant runs on Claude Opus 5.6 through the Claude API. It posts to a team chat through a tool.

**Monday.** I asked how long the festival website would take and got an estimate without changing any prompt. Claude Opus 5.6 can do this for one task or a full roadmap. The number was meant for volunteers, though, and these rough estimates usually assume that the model does the job. I asked again and said that people would do the work.

**Tuesday.** The poster illustration was plain, which is how Claude Opus 5.6 treats visual work unless asked for more. I added "Make visuals look better." to the `user` message that requested it. That prompt improved most visuals in Anthropic's testing, especially illustrations and graphics, at about 15–40 percent more output tokens and a considerably longer wait.

**Wednesday.** A chat post showed one list as two. A bullet ended in a quote that wasn't indented, a fault that Anthropic's testing saw most in messages written through a tool. New conversations now have this system prompt line, which stopped the splits in that testing:

```text
When a quote or code block belongs to a bullet, indent it under that bullet so the list stays one list.
```

**Thursday.** Our system prompt includes Anthropic's sample text for strict length limits, which normally has the model aim for about 70% of a limit. A park permit form allowed 200 words. For a piece written for a form or application, or an edit of the user's own text, the sample says to stay just under the limit instead.

**Friday.** The 200-word cap came with a single request, so under that text it covered only that reply. A cap set for the whole conversation would have held until someone asked for something longer.